**Briefing: the Addgene plugin for Claude**

Addgene appears among the plugins in the Claude marketplace, at claude.com/marketplace/plugins/addgene, under the one-line summary "Search Addgene's catalog of plasmids and viral preps." The page carries an "Add to Claude" link.

*The organization.* According to its marketplace listing, Addgene is "a nonprofit repository for plasmids, viral vectors, and other materials developed by the global research community." The materials it holds, on that description, originate with researchers around the world.

*The purpose.* A user connects their Addgene account to Claude and can then search Addgene's catalog. The search covers two kinds of item, plasmids and viral preps. The listing describes the repository more broadly than it describes the search: the repository includes "other materials," while the stated scope of the search is those two categories.

*The tools.* Five tools come with the plugin, and the listing gives them in alphabetical order:

- `get_genbank_url`
- `get_plasmid`
- `get_viral_prep`
- `list_plasmids`
- `list_viral_preps`

Four of the five names refer directly to the two searchable categories. Plasmids appear in `get_plasmid` and `list_plasmids`, and viral preps appear in `get_viral_prep` and `list_viral_preps`. The remaining tool, `get_genbank_url`, is the only one whose name mentions neither plasmids nor viral preps.